**Q: In `claude agents`, Shift+Enter is supposed to launch the task and drop me straight into it. Now it just adds a blank line. Bug?**

No, the binding changed in Claude Code v2.1.248. That release made `Shift+Enter` in agent view's dispatch input, the box where you type a new task, insert a newline, matching the main prompt. Before v2.1.248, `Shift+Enter` dispatched the session and attached to it, which is the behavior you remember.

The same release put dispatch-and-attach on `Ctrl+Enter`, in terminals where the `?` overlay lists `ctrl+enter to start and open`. Check that overlay to see whether your terminal qualifies. Agent view is in research preview, so its keyboard shortcuts may change.